Whether a platform stores brand documents decides how the Brand Voice plugin classifies it during discovery. Slack, Gong, Granola and Figma are useful for patterns but do not hold brand docs, so they count as supplementary platforms. Decks, templates, style guides and brand guidelines live on Box, Google Drive, Confluence, Notion and Microsoft 365 (SharePoint/OneDrive), which count as document platforms. This two-way classification is set out in the plugin's discover-brand skill.